JAKALA's hybrid agent model, which combines Claude-based production agents with human teams that review and approve their proposals, changed how senior staff spent their time. According to Anthropic's case study of the Milan data and AI company, roughly 70 percent of the senior time previously spent on data assembly, reporting, and status documentation moved to strategic and advisory work on accounts running the model. Before the change, senior planners on multi-market accounts spent 40 to 60 percent of the week assembling data, building reports, and stress-testing hypotheses.